**Q: I'm new to administering this. One of our Enterprise Grid workspaces isn't paired to any Claude organization, but it shares a channel with one that's paired to ours. Can Claude Tag answer there, and who pays?**

It can, under two conditions. The app must be installed for the entire Slack organization, and the enable switch at the top of the **General** tab on your organization's **Slack** page (**Claude's access > Channels > Slack**) must be on.

In that channel Claude Tag uses the access and settings on the **Slack** page, and the work bills to your Claude organization. A reply isn't guaranteed: the guest check can refuse it where guest access is at its default **Restrict**, and Claude checks which workspaces the sender belongs to before acting on a request.